**Questions and answers on the Zoom RTMS media WebSocket**

These answers follow the RTMS connection architecture reference in the Zoom plugin, a partner-built Claude plugin in anthropics/knowledge-work-plugins. Zoom RTMS streams session media to a developer's server, using a signaling WebSocket for control and a media WebSocket for data.

**What does the media WebSocket do?**
It is Phase 2 of the connection, the data plane, and it carries audio, video, transcript, chat and screen share data. It configures the media by setting parameters such as codec, resolution and fps, receives the binary media data, and exchanges heartbeats to stay alive.

**Where does its URL come from?**
The signaling handshake response provides it, in `media_server.server_urls.all`. The signaling WebSocket gets its own URL from a different place, the `server_urls` field of the webhook payload.

**How does a client tell one kind of media from another?**
The Media Server labels each kind with a `msg_type`. Audio Data is 14, Video Data is 15, Screen Share Data is 16, Transcript Data is 17 and Chat Data is 18.

**Is there always exactly one media WebSocket?**
No. In Split Mode, which the plugin's reference recommends, audio, video, transcript and screen share each have a dedicated WebSocket alongside the signaling one. The alternative, Unified Mode, uses one media WebSocket for everything.

**What does Split Mode gain?**
The reference credits it with independent reconnection per media type, better reliability and fault isolation. A dropped screen share connection, for example, can be reconnected separately from the audio connection.